**One of my messages in the Claude Code `/rewind` list says "No code restore". Meaning?**

That message has no checkpoint of its own. A checkpoint is a restore point for the files Claude edits, and Claude Code creates one for each prompt that starts a turn. A message you typed while Claude was still working arrives in the middle of a turn, so the rewind menu can mark it **No code restore**.

If you want to undo the edits Claude made after it, select the prompt that started that turn and choose **Restore code** or **Restore code and conversation**. Doing so reverts Claude's file edits from the entire turn, including those made before your message arrived.